Priya noticed that her indexing job sends every page of each lease to Claude just to produce a short description used for sorting search results. She wonders whether all of that text is necessary.

For the first ranking, it isn't. In the Summary Indexed Documents example of the Claude Cookbook guide "Summarization with Claude", each document gets an index summary, which is later scored against a query to choose the best document. That summary is built from only the beginning of the text, because the initial ranking needs little information. The Python prompt inserts a slice:

```python
prompt = f"""
Summarize the following sublease agreement.
Sublease agreement text:
{content[:2000]}...
Summary:
"""
```

The shortened prompt above keeps the guide's `content[:2000]` slice and goes to `claude-sonnet-5-5`. The complete document is still stored, and the later clause-extraction step receives the chosen document in full.